`EnforcedSpendLimitReached` is the stem that the Claude API SDKs (latest versions) derive from the error code `enforced_spend_limit_reached`, since every code gets a class or constant named after it.

- Python: `anthropic.EnforcedSpendLimitReachedError`
- TypeScript: `Anthropic.EnforcedSpendLimitReachedError`
- Ruby: `Anthropic::EnforcedSpendLimitReachedError`
- Java: `com.anthropic.models.EnforcedSpendLimitReachedException`
- PHP: `Anthropic\EnforcedSpendLimitReachedException`
- C#: `Anthropic.Models.AnthropicEnforcedSpendLimitReachedException`
- Go: `anthropic.ErrorCodeEnforcedSpendLimitReached`
- Rust: `ErrorCode::EnforcedSpendLimitReached`

Classes for other error codes might be in other namespaces.